An editor at a tabletop-adventure publisher flagged a monster entry that stopped halfway through a paragraph. The Ruby pipeline had sent the bestiary prompts to Claude in bulk and published everything marked as a success.

That mark covers more than finished answers. In the Claude Ruby SDK, a Message Batch result (the outcome of one request in a group submitted together) with type `:succeeded` includes refused replies and cut-off replies. To tell them apart, the pipeline must read `result.message.stop_reason`, which says why the reply stopped, before treating the text as complete.

```ruby
client.messages.batches.results_streaming(batch.id).each do |entry|
  result = entry.result
  next unless result.type == :succeeded
  puts "[#{entry.custom_id}] #{result.message.stop_reason}"
end
```

With the stop reason recorded next to each `custom_id`, the publisher can hold back refused or truncated entries.